Pasting a secret into a text editor and fixing permissions afterward is how a print shop's engineer usually handles credentials, and last time the result was an empty file. The secret this time is the connect token for a Claude Enterprise MCP tunnel on Docker Compose, the credential the tunnel client uses to authenticate with Anthropic.

Run this in bash or zsh from the deployment directory, as a user with `sudo`:

```bash
(
  sudo -v && printf 'Connect token: ' && read -rs TOKEN; echo
  [ -n "$TOKEN" ] && printf %s "$TOKEN" |
    sudo install -m 0400 -o 65532 -g 65532 /dev/stdin data/connect-token &&
    sudo ls -l data/connect-token
)
```

The prompt is silent, so the token stays off the screen. Nothing is written when the input is empty. The file gets mode `0400` with owner and group `65532`. In the final listing, expect the current time and a size above zero.